A reviewer on a climbing-gym route-setting assistant receives a branch labelled "fixes." Some changes were tested on real chats, some are only ideas, and one might change what Claude Opus 5.5 says. Nothing marks which is which.

For preserved thinking on the Claude API, where edits to already-sent content invalidate later `thinking` blocks, fixes go out as one diff per cause, each with one of three tags:

- *Applied and measured*: break share (the share of conversations with a break) and first-break turn, before and after, plus an eval score where an eval exists.
- *Proposed*: listed with its expected effect.
- *Needs an eval*: a behavior-affecting change that lacks one, safety fixes aside.

The diffs are numbered in application order. The production `prefix_mismatch_behavior` setting is separate: it is the last diff and needs explicit approval.